A freelance developer named Tobias has just edited, by hand, the configuration file that lists the hooks in his Claude Code plugin. He isn't sure he kept the structure right, and he wants to find out before handing the plugin to his client.

The file is `hooks.json`, and the plugin-dev toolkit in the anthropics/claude-plugins-official repository has a script for checking it. `validate-hook-schema.sh`, part of the toolkit's hook-development skill, validates `hooks.json` configuration files for correct structure and common issues. It takes the path of the file as its argument:

```bash
./validate-hook-schema.sh path/to/hooks.json
```

The example in the README that accompanies the script runs it from the plugin's own folder:

```bash
cd my-plugin
./validate-hook-schema.sh hooks/hooks.json
```

The same README advises validating `hooks.json` after any change, so Tobias reruns the command every time he edits the file.